Claude Sonnet 5.5 rejects `thinking: {type: "disabled"}`, and four further changes break code written for Claude Sonnet 5:

- A forced `tool_choice` returns a 400.
- Thinking blocks are tied to the model and the conversation.
- Computer use on the Claude API and Google Cloud needs the `computer_toolset_20260801` toolset.
- The advisor tool rejects Claude Opus 4.8, Claude Opus 4.7 and Claude Sonnet 5 as advisors.